**A teammate may have configured Claude in this Slack channel already**

*Question: I inherited #incidents and suspect someone tuned Claude there months ago. Surely adding a Terraform resource just layers my settings on top?*

It doesn't layer. If the channel is already set up in Claude Tag, the first apply of an `anthropic_beta_claude_tag_slack_channel` resource clears any stored settings that your `settings` attribute leaves out. You can't restore them, and clearing them can turn Claude on or off.

Look the channel up with the Claude Tag API (beta, Claude Enterprise organizations only) before writing anything:

- **The lookup returns nothing:** add the resource.
- **The lookup returns the channel:** it's already set up, so import it into Terraform, or write each setting that you want to keep.